**`tool_use` turns need their `tool_result` partner**

A `tool_use` turn is an assistant message in which Claude requests a tool call, and the `tool_result` user turn answers it. The Claude API rejects a history in which a continued turn lacks that answer. Anyone mirroring messages from the beta Python tool runner to allow a restart must store both halves; the second comes from `runner.generate_tool_call_response()`, called only for `tool_use` or `pause_turn` turns.

```python
history.append({"role": "assistant", "content": message.content})
if message.stop_reason == "tool_use":
    history.append(runner.generate_tool_call_response())
```